**My workflow file has a step that asks GitHub for an identity token to use with Claude, but I never touched `permissions`. Does that block matter?**

It does. GitHub hands an identity token only to a job that explicitly requests one, and the way to opt in is the `id-token: write` permission. A GitHub Actions workflow that uses Workload Identity Federation, which swaps GitHub's token for a short-lived Anthropic access token to call the Claude API, has to declare it:

```yaml
permissions:
  id-token: write
  contents: read
```

You have two places to put the block. It can sit at the workflow level, at the top of the file, or at the job level, inside the job that fetches the token. Either placement satisfies the requirement.